# Decision guide: which account needs attention first, and what to do about it

The account-intelligence breakout of Anthropic's Agent SDK workshop (anthropics/agent-sdk-workshop) starts with `./workshop breakout account-intelligence` and uses account A-2201 as its default task. This guide gives the decisions that its agent is expected to reach.

## Reading individual accounts

| Account | Expected finding |
|---|---|
| A-3340, Azurite Clinical Networks | At risk, and easy to spot |
| A-1908, Glasswick Content Works | An expansion opportunity, found in interaction INT-0876 |
| A-2201, Pelledryn Data Sciences | Sponsor risk, flagged with the starting prompt and missed when the prompt is stripped to "summarize the account" |

## Choosing a priority

When the request is "Review all four accounts, which needs attention first?", the expected top choice is A-2201, even though its metrics are strong. It is the breakout's edge case: a Growth plan account with $3,200 in monthly recurring revenue and an April 5 renewal 30 days away, healthy on every usage measure while its executive sponsor is leaving. The test is whether the agent brings that departure to light.

## Choosing a play for A-2201

A standard renewal is the wrong play. The account is in a champion transition, and the actions depend on who is available.

- **While David Oyelaran, the sponsor, is still there:** move the renewal conversation earlier if possible so that he can give a warm handoff.
- **As soon as his replacement is named:** get an introduction and arrive with the value story prepared.
- **With Sarah Vance, the day-to-day owner:** deepen the relationship, since she is the best remaining advocate.